**API wait limits for `ui.render` and `plugin.register`**

`ui.render` and `plugin.register` hooks in a Claude Code mod have a cap on how long they wait on mods API calls (the methods under `$`) for one event. A `ui.render` hook, which returns a tree of elements to draw, may wait 30 seconds. A `plugin.register` hook may wait 10 seconds, and time in `$.ui.ask` is left out of that count. Both the `ui.render` limit and the `$.ui.ask` exemption require Claude Code v2.1.326 or later.